Owen is a freelance grant writer with one directory per application, plus a parent directory holding budgets and bios that every application reuses. He can't decide how much of his drive to point Claude at, and he wants to know where new drafts will land.

Claude Cowork supports either scope. In the Claude desktop app, which is where working in a computer folder is done, he selects Work in a folder in the chat bar. Cowork reads what the chosen folder contains and saves new files alongside the existing ones. For a single application, Owen can scope it to that application's folder. When several tasks draw on the shared budgets and bios, he can point it at the broader directory that those tasks share.